**The microphone button notice in Claude Code's VS Code extension**

The microphone button in the Claude Code extension for VS Code gained a notice in version 2.1.307, released October 21, 2026. The notice appears when voice dictation stops by itself. That happens in two cases: 15 seconds pass without recognized speech, or dictation reaches its 2-minute limit. The notice states the reason for the stop and says that the text dictated so far is kept.